A solutions architect studying how agencies deliver AI wonders why a firm would reach a model through a client's existing cloud provider when it could connect directly. Marco Di Dio Roccazzella, Global Managing Director of JAKALA's Data and AI Business Line, explained his company's reasoning in Anthropic's case study. Most of JAKALA's enterprise clients, he said, have already settled their AI procurement, security review and data-governance frameworks around AWS or GCP.

"Going through Bedrock or Google's Agent Platform meant we inherited those controls," he said. "In regulated verticals, this collapsed a process that historically took months into weeks." The Milan-based data and AI company picks whichever surface matches each client's infrastructure: Claude on Amazon Bedrock, Claude on Google Cloud Agent Platform, or the Claude Platform directly with the API.